When a request for one Claude Tag Bundle fails, the failure can be one of the Claude API's general HTTP errors, which any method can return, or an error with a code listed for the beta Get Bundle endpoint. A listed code such as `compliance_configuration_restricted` is read from the response body. Its location there is `error.details.error_code`.